Diego's scheduled report of pending user profiles usually runs cleanly against the Claude API. One night it failed with `overloaded_error`, and he spent an hour checking his query string for a typo that was not there.

His request used the `enforcement_status[]` query parameter of the List User Profiles endpoint, `GET /v1/user_profiles`, which returns only profiles with a chosen status (`unrestricted`, `pending`, `restricted` or `banned`). A request filtered this way fails with `overloaded_error` when a profile's enforcement actions cannot be read for the moment. The condition is a momentary one, so Diego's job can send the same request again later instead of treating the failure as an empty result.

A different error applies to older beta headers: under `user-profiles-2026-09-04` and earlier, the same parameter is rejected with `invalid_request_error`.